An offboarding job that removes departing staff from a Claude Enterprise organization through the Admin API has to leave certain people out. The API will neither remove them nor change them, and it cannot grant their roles to anyone else, since those roles are assigned in claude.ai organization settings. The job can spot these members by role: they hold an administrative one, which means `owner`, `membership_admin` or `primary_owner`.